**The nextflow-development skill as a prototype**

The nextflow-development skill, in the bio-research plugin of Anthropic's knowledge-work-plugins repository, describes itself in its disclaimer as a prototype example. It demonstrates how to integrate nf-core bioinformatics pipelines into Claude Code for automated analysis workflows. The current implementation supports three pipelines: rnaseq, sarek and atacseq. The disclaimer calls this a foundation that enables the community to expand support to the full set of nf-core pipelines.